# Unsupported settings in Message Batches API requests

The Message Batches API, which runs Claude Messages requests asynchronously, returns a validation error for a short list of Messages API settings. `max_tokens: 0` is one of them, and five other kinds complete the list:

- `stream: true`
- `speed`, the Fast mode parameter
- `fallbacks`, the parameter for server-side fallback
- the Async tools features, namely `status` on a `tool_result` block and the `wait_20261101` tool
- `server_timeout_minutes`, the beta Server timeout parameter

Apart from this small set, almost any request that the Messages API accepts can go into a batch.